A publishing house's nightly Python job copies Claude spend into a warehouse table, and it crashes on rows for work that has no cost code.

The job reads the Usage and Cost Analytics API's cost report by claude.ai project and project tag, in beta for Claude Enterprise organizations. A project tag is a key and value on a project. Each row in the response's `data` list has `starting_at`, `ending_at`, a `group` object with `claude_project_id` and `tags.claude_project.<tag key>`, and a `cost` object with `currency`, `amount`, `list_amount` and `requests`.

Falling back to empty dictionaries keeps the Python SDK loop running when a tag is missing:

```python
client = anthropic.Anthropic()

rows = client.beta.organization.analytics.cost.list(
    starting_at="2026-11-01T00:00:00Z",
    ending_at="2026-12-01T00:00:00Z",
    group_by=["claude_project_id", "tags.claude_project[cost_code]"],
    limit=1000,
)

for row in rows:
    tags = row.group.tags or {}
    cost_code = tags.get("claude_project", {}).get("cost_code")
    print(f"{row.group.claude_project_id}, {cost_code}: {row.cost.amount}")
```

Rows without a value print `None` for the code.